Five messages make up the core initialization and command set for Zoom Smart Embed. Three of them are `zp-init-config`, `zp-make-call` and `zp-input-sms`, and the remaining two, `zp-contact-search-response` and `zp-contact-match-response`, end in `-response`. All five begin with the `zp-` prefix. This set is recorded in the Smart Embed Event Contract, which belongs to the phone skill of the Zoom plugin for Claude in Anthropic's knowledge-work-plugins repository.